Arjun, a support engineer, needs two things from his Claude Code session: the SQL query Claude just wrote, for a chat message, and the whole debugging conversation, for an incident write-up. Dragging the mouse across terminal text keeps catching stray lines.

Claude Code has a command for each need. `/copy` puts the last response on the clipboard, or a selected code block instead, which is how Arjun takes just the query.

`/export` works at a larger scale. It saves the current conversation, and the destination can be either a file or the clipboard. For the write-up, Arjun exports to a file and attaches it to his report.